**How to move security testing ahead of production**

"Find bugs before you ship them" is the third recommendation in Anthropic's "Preparing your security program for AI-accelerated offense." Its premise is that you should assume bugs reaching production will eventually be found, so security testing needs to happen well before that point. The steps below arrange part of Anthropic's advice along the path from commit to deployment.

1. **Check code in continuous integration (CI).** Add static analysis and AI-assisted code review to the CI pipeline, and block merges on high-confidence findings. If false positives make blocking impractical, keep the check and address the tooling. The OWASP Application Security Verification Standard defines what "passing" a test looks like at three levels of rigor.

2. **Choose a static analysis tool.** Static application security testing (SAST) tooling that runs as a CI action, with OWASP Top 10 and language-specific rule sets, is widely available. It comes both as open source and built into code hosting platforms. Anthropic names CodeQL on GitHub as the most common starting point.

3. **Secure the build.** An attacker who can inject code between commit and deployment does not need to find a vulnerability. The SLSA security framework offers a graded path: lower levels establish which commit produced which artifact, and higher levels make the build itself verifiable.

4. **Assess build provenance.** OpenSSF publishes a reusable workflow that produces SLSA Level 3 attestations from GitHub Actions. Anthropic says adopting it is significantly less work than the SLSA spec suggests.

5. **Test staging as an attacker would.** Add automated penetration testing to the continuous delivery pipeline. This lets you run against staging the same scanning that attackers will run against your production systems.